Allowing the calls that an idle event lists takes a few lines of Python in Claude Managed Agents (beta), provided the session has no custom tools and isn't running in a self-hosted sandbox. Place them in your tool confirmation handler's event loop, with `stop` holding the event's `stop_reason`:

```python
for event_id in stop.event_ids:
    client.beta.sessions.events.send(
        session.id,
        events=[{"type": "user.tool_confirmation", "tool_use_id": event_id, "result": "allow"}],
    )
```

A subagent's idle event may come before its call events, in which case a 400 error is possible. Each listed ID becomes the `tool_use_id` of one `user.tool_confirmation`.